Next month a new hire joins a small legal team, and the team lead realizes that the list of agencies they follow has never been written down. She has just answered questions about it aloud, in effect, while setting up the Regulatory Counsel plugin from Anthropic's claude-for-legal repository.

The setup skill, `/regulatory-legal:cold-start-interview`, can turn those answers into a document. If the user didn't upload a watchlist or prior gap analysis, the skill tells Claude to make an offer at the end of the watchlist section: "Want me to write this up as a standalone watchlist memo you can share and maintain?"

The memo holds the same content the interview just captured: the regulators, why each is watched, and the feeds behind them. It comes in a format she can circulate or hand to the new hire.